Prebuilt skills, the `docx`, `pdf`, `pptx`, and `xlsx` skills offered on the hosted Claude Managed Agents service, can't be named by an agent on a self-hosted server. Such an agent is refused. The source for these skills is published at https://github.com/anthropics/skills. Upload the source of the skill that you need to your server as a custom skill, and have the agent use that custom skill.